The user profile enrollment link works for whoever has it, up to the moment it expires. For that reason a Claude Platform developer should give it only to the end customer it was created for. Within that customer, the right recipient is an admin or owner of their Anthropic organization, as no other role can link a user profile in the Verification Portal.